# Decision guide: does this segment need its own reference image?

The QuickDesign skill (anthropics/claude-plugins-community on GitHub) has the agent, such as Claude, check every segment of a multi-segment video against three questions before drafting prompts. The reference image is the picture that anchors the subject's appearance in the generated video.

**1. Is the segment pure talking head?** This means the on-screen model talks or voices over, with no major change of prop or pose from the previous segment. If so, make no new image. The source reference serves the whole video and the cost is 0 image edits. The skill calls this the typical case, for example a UGC promo in which the model just speaks across segments.

**2. Does the segment need a state that the source reference contradicts?** Examples are glasses off where the source has them on, or hands holding up a product where the source has hands at the sides. If the change is significant, generate a state-matched reference for that segment with the image model nano-banana-2, at about 24 credits per edit at 2K. Skipping this step means the action description loses to the reference, and the break in state is visible at the cut.

**3. Is it borderline?** Sunglasses that come off partway through a shot could go either way. Ask the user in the plan summary before spending credit. The skill's sample wording is: "Seg 2 needs glasses-off at the close. Source has glasses on. Generate a glasses-off reference image (~24cr) or trust the action line and risk the reference winning?"

At worst, a 3-segment video with a distinct prop or pose state in each segment can need 3 nano-banana edits, about 72 credits, plus 3 reference-to-video (R2V) calls. That total belongs in the plan summary so the user can simplify the arc if cost matters.